**Q: How do I tell a request our Inference hook blocked from one that slipped through unchecked?**

The Claude Compliance API records these per-request outcomes under two activity types in `GET /v1/compliance/activities`. `inference_hooks_request_denied` means that Inference hooks inspection denied the request and it was blocked. `inference_hooks_request_failed_open` means that the request went ahead without inspection, because a verdict could not be obtained and your organization's Inference hooks configuration is set to fail open (let requests through uninspected on failure).

Neither type is written while the Inference hooks circuit breaker is tripped, since no per-request Inference hooks activities are recorded in that state. Look for `inference_hooks_circuit_breaker_tripped` when you see a gap.

```
GET /v1/compliance/activities?activity_types[]=inference_hooks_request_failed_open
```